After connecting the GitHub MCP server to Claude Code, a release manager wants to see which of its tools Claude calls while preparing a changelog. He'd rather not scroll back through the conversation to find out.

A `PreToolUse` hook, a shell command that Claude Code runs before a tool is used, can record each call. MCP tools are named `mcp__<server>__<tool>`, so the regex matcher `mcp__github__.*` limits the hook to tools from the server named `github`:

```json
{
  "hooks": {
    "PreToolUse": [
      {
        "matcher": "mcp__github__.*",
        "hooks": [
          {
            "type": "command",
            "command": "echo \"GitHub tool called: $(jq -r '.tool_name')\" >&2"
          }
        ]
      }
    ]
  }
}
```

The command pulls `tool_name` from the hook's JSON input with `jq` and writes it to stderr through `>&2`. Using stderr keeps stdout clean for JSON output and sends the message to the debug log.